**When should a Claude Managed Agents session use a vault, and when a workload authorization grant?**

Ask whose identity the call is made under.

Vaults are stores of per-user credentials for third-party services. You register the credentials once and reference them by ID when you create a session. They fit the case where each of your users has an account of their own on the outside service.

Workload authorization grants, a feature within vaults, are short-lived signed grants that let an agent call an OAuth-protected MCP server as itself. You have no secret to store. They fit the case where the agent, not one of your users, is the caller of that MCP server.